Diego writes a scraper that runs inside a sandbox, and he does not want cookies from the sites it visits to reach the scraper process. Anthropic's Sandbox Runtime (srt) handles this in its proxy with `network.stripResponseHeaders`, a list of response headers that are never passed back to the sandboxed client. For cookies the value is:

```json
["set-cookie"]
```

He does not need to list each spelling a server might use. srt matches the names case-insensitively and folds `-`, `_` and `.` together, so the one entry also catches `Set-Cookie` and `set_cookie`. The setting is one of srt's request-rewriting options, which go with the `network.filterRequest` callback set by library consumers. They are read when the proxy starts and `updateConfig` does not change them, so Diego sets the list first.